**Worked example: migrating an analytics assistant to Claude Fable 5.2**

A team runs an assistant that chats with analysts, carries out long agentic tasks, and ends each with a handoff. Its prompt was written for Claude Opus 5.5.

**Chat lines.** The prompt holds the two sentences from the Prompting Claude Opus 5.5 guide that tell the model to treat a prior answer as done and think about the new message. In Anthropic's tests at `high` effort, these made Claude Fable 5.2 think less on follow-ups and mention its earlier mistakes far less often. The analysts want old answers re-examined, so the team removes both. A team without that need would check that self-correction survives before using them.

**Memory.** The notes file has collected cautions, some possibly written by the model. One reads "never retry" and dates from a problem since fixed, so it is deleted. Remaining absolute rules gain a scope and a reason. Had the system been stuck already, a restart with trimmed memory and notes would have been an option.

**Handoffs.** Early testers judged Claude Fable 5.2's writing better than Claude Fable 5.1's and about as clear as Claude Opus 5.5's, but analysts never see the tool calls or files. The team adds Anthropic's "Communicating clearly" text. It asks for self-contained messages aimed at an intelligent, low-context reader, with main points first, plain vocabulary, no invented labels, mostly ASD-STE100 Simplified Technical English style, and bullets only for separate items. Anthropic observed reduced density and fewer semicolons on agentic tasks, plus shorter sentences on workflow automation. The team tailors the text by adding a length instruction, and applies all system prompt changes to new conversations only.